**What an attendee must supply to enter a meeting**

Mei designs the screens for a conference organizer's mobile app. She is drawing the form that attendees fill in to enter a Zoom session and asks the developer which values the code cannot do without.

The developer checks the Zoom plugin, a partner-built Claude plugin in Anthropic's knowledge-work-plugins repository. Its Wrapper API Reference for the Zoom Meeting SDK React Native package gives highlights of the join config, the object passed to `joinMeeting(config)`. Two fields are required: `userName` and `meetingNumber`. The optional fields include `password`, `zoomAccessToken`, `vanityID`, `webinarToken`, `joinToken` and `appPrivilegeToken`.

A config with only the required fields looks like this:

```ts
await joinMeeting({ userName, meetingNumber });
```

Mei's flow therefore has to provide a name and a meeting number, and the developer can add `password` or any of the other optional fields to the same object.